**Paging through a remote session transcript**

A remote session transcript from the Claude Compliance API arrives in pages. To continue reading, a client takes the token from the current response and sends it back in the `page` parameter, repeating until the token comes back null, which signals that no rows remain after that page. The token is meant to be passed along unchanged: parsing it or keeping it long-term is unsafe, since its format can change without notice. The response field holding the token is `next_page`.